`configs` is an optional field on two toolset entries in the `tools` array of the Claude Messages API: the browser toolset (`browser_toolset_20260801`) and the computer toolset (`computer_toolset_20260801`). It holds overrides for individual members of the toolset, keyed by member name. The field is sparse, so a member whose key is missing uses its defaults. Leaving `configs` out, sending null and sending `{}` all mean the same thing, so these three entries are equivalent:

```json
{"type": "computer_toolset_20260801"}
{"type": "computer_toolset_20260801", "configs": null}
{"type": "computer_toolset_20260801", "configs": {}}
```